After a rewrite, an event-ticket resale helper lowercases and trims email addresses before hashing them. The old code hashed them as typed. One organizer with two accounts, one from each era, now has two different values for the same address.

These values go into user profiles, the Claude API records that identify each end customer, as `external_user_details.email_hash`; names use `external_user_details.name_hash`. The developer chooses the hash function and computes the values. Anthropic uses them to see which of the organization's user profiles share a name or email address, and only values computed the same way match.

The fix is one shared routine: the same function for every user profile, with case and whitespace handled identically. Older hashes can be brought in line, because a value in `external_user_details` can be replaced later, though it can't be cleared.